A logistics company summarizes shipment notes with Claude Opus 4.5 and starts each reply itself with the text `"Summary: "`. The requests fail with a 400 error. A second job, which opens the reply with a brace and also asks for schema-following JSON, fails too.

Both jobs send a prefill, an `assistant` message placed last in `messages`. On Claude 4.5 and earlier models, the Claude Messages API rejects a prefill that ends with whitespace, so the first job should drop the trailing space:

```python
{"role": "assistant", "content": "Summary:"}
```

The second job combines a prefill with `output_config.format`, the setting for structured outputs, and those models return a 400 error for that pair as well. The developer has to remove one of the two. To tell such failures apart, she reads the `message` in the 400 error, which states the cause.